**Reading memory versions from Rust**

*New to the Anthropic Rust SDK. I expected versions to hang off `memories()`, and I don't see them there. Where are they?*

Memory versions have their own beta client directly under memory stores: `client.beta().memory_stores().memory_versions()`. Two of its methods read versions.

To get the versions in a store, call `list(MemoryVersionListParams)`. It sends `GET /v1/memory_stores/{memory_store_id}/memory_versions` and returns `Page<BetaManagedAgentsMemoryVersion>`.

When you already know a version's ID, call `retrieve(MemoryVersionRetrieveParams)`. That request is `GET /v1/memory_stores/{memory_store_id}/memory_versions/{memory_version_id}`, and awaiting it yields one `BetaManagedAgentsMemoryVersion`. Both paths start from the memory store ID, and neither has a `memory_id` segment.